What does a developer need in place to offer login with a Claude account from a connector, an app or a website? One thing to confirm up front is the team's organization and which API it is on. Sign in with Claude, currently a beta service, requires a Claude Console organization on the first-party Claude API (`api.anthropic.com`).